**Minimum Ruby SDK versions for fast mode, adaptive thinking and the 4.6 models**

Fast mode on `claude-opus-4-6` was enabled in anthropic-sdk-ruby 1.19.0 on 2026-02-07, two days after adaptive thinking and Claude Opus 4.6 itself shipped in 1.18.0 on 2026-02-05. A developer looking for the Sonnet model of that generation finds `claude-sonnet-4-6` from release 1.20.0, dated 2026-02-17. The preview model `claude-mythos-preview` came to the Anthropic Ruby SDK later, on 2026-04-07, in release 1.29.0.